The `#` key in Claude Code is presented in Anthropic's November 2025 CLAUDE.md guide as a way to add instructions that a user finds themselves repeating. These additions accumulate into a CLAUDE.md, the project context file, that reflects how the team works. The guide says `/init` is good for getting oriented quickly, but that the real value comes from iterating on the generated file over time.